Passengers standing on a ferry quay ask a Claude-powered timetable assistant when the next boat leaves. After a prompt rewrite, the developer tells the operator that replies take a third less time. The operator still can't tell whether people get an answer before boarding closes.

Latency is a side-channel metric, a number that an eval records next to its quality score. The `/claude-api build-eval` workflow reports such metrics as absolute values first and only then as relative changes like "33% faster than baseline". The absolute value is what people feel in production, and a percentage by itself hides whether the wait is 2 s or 20 s. The developer therefore leads with the measured figure, in the style of "19.8 s/turn", and adds the comparison with the baseline after it.